Priya is a security analyst at a retailer. Whenever a manager asks her a question about open vulnerabilities, she clicks through several screens in Mend.io, copies numbers out, and assembles a spreadsheet by hand. She wants to just ask the question and get the answer.

For security teams, Mend AppSec MCP offers a direct way to query Mend.io platform data through Claude. It is available as a listing in the Claude marketplace, where it is described as bringing Mend.io application security (AppSec) intelligence into Claude. The listing states the benefit for people like Priya plainly: they can get at the data without digging through dashboards or building manual reports.

Once the MCP is added to Claude, Priya puts her manager's question to Claude, and the answer comes from the organization's Mend.io data.